Hannah manages IT for a regional furniture retailer. The merchandising team has asked to have Claude beside their Google spreadsheets, and she would like to start with that team and consider the rest of the company later. She needs to know where the rollout is handled and whether it can be limited.

Admins can deploy the Claude for Google Workspace add-on from the Google Admin console, and they have two choices of scope: their domain, or selected groups. Hannah can pick the merchandising group for now, while deploying to the domain is the option that covers the retailer broadly. The add-on opens Claude in a sidebar next to a file in Google Docs, Sheets, or Slides, where Claude can read the file and make changes. Anthropic announced it on October 6, 2026 as a public beta on all paid plans.